`external_storage.failed` and `external_storage.recovered` reach your endpoint only if your Claude API organization has organization webhooks (beta) turned on. Alongside these events about customer-owned storage buckets, Anthropic usually emails certain members when a bucket fails or recovers. The recipients are those whose role lets them manage encryption keys, such as `admin`. Having an encryption key isn't a condition for getting the emails.